Instead of a qualitative word, an oncall handoff report gives a number, the time window that the number covers, and a link to its origin. The sample weekly digest in the report template shows the style with an incident described as "SEV2, 42 min, ~2.7k failed checkouts". This requirement is the "Quantify" rule in the template used by the `oncall-handoff` skill of the claude-tag-oncall plugin, published in the anthropics/claude-tag-plugins repository.